The Emergency Addresses group of the Zoom Phone API has five endpoints, each with its own granular OAuth scope in `:admin` and `:master` form. The Zoom plugin's scopes reference in anthropics/knowledge-work-plugins pairs them as follows. Listing addresses uses `phone:read:list_emergency_addresses`, and getting one address's details uses `phone:read:emergency_address`. Adding an address uses `phone:write:emergency_address`, updating one uses `phone:update:emergency_address`, and deleting one uses `phone:delete:emergency_address`. A complete scope name includes the suffix, as in `phone:update:emergency_address:admin`.